Helping agents perform better on token-intensive tasks was Anthropic's reason for moving several Claude Platform tools to general availability on February 17, 2026, the day it also released improved web search and web fetch. Five tools made the move: tool use examples, tool search, programmatic tool calling, memory and code execution.